**Tracking a wallet's native asset by balance diff in TRES Finance**

Daily balance-diff tracking of a chain's native asset on one wallet is configured through `balanceRollupSettings`, as in this Ethereum example:

```graphql
setPlatformSettings(platform: ETHEREUM, internalAccountId: {id}, balanceRollupSettings: {assetIdentifiers: ["native"], interval: DAILY})
```

Before running it, Claude is told to look up the wallet's internal account `id` from its address, read `platformSettings(platform: ETHEREUM, internalAccountId: {id})`, describe the balance rollup it plans to add, and wait for the user to approve. The instructions belong to tres-settings-management, a skill in the TRES Finance plugin for Claude Code.